How can agents and environments for Claude Managed Agents be tracked in version control like ordinary code? Keep them as files in your repository and manage them with the `ant` CLI's `ant apply` command. The approach, called managing resources as code, extends beyond agents and environments to other Claude Managed Agents resources. After applying the files, you can drive a session from the shell by handing the resulting agent and environment IDs to `ant beta:sessions create`.